**Q: Where inside Harvey can customers choose Claude?**

Customers of Harvey, the legal AI company, can select Claude models across key product surfaces of its platform. Anthropic's case study on Harvey names three of them: Assistant, Vault and Workflows. It introduces them with the word "including," so the three are not presented as a complete list. The stated purpose is to help customers review and draft documents faster and more efficiently, and to do so in the voice and tone of their own organization or of their end customers. Of the three, the case study singles out Workflows as particularly well suited to Claude's instruction-following capabilities.